**Q: Suppose a colleague drops a spreadsheet marked Confidential into a Claude project. Where would that label turn up in the Compliance API?**

Look at the upload event for that spreadsheet in the Compliance API's Activity Feed. Anthropic uses this same case as its example for the Microsoft Purview sensitivity labels beta, announced Dec 9, 2026 for eligible Claude Enterprise organizations: when someone adds a spreadsheet labeled Confidential to a project, the upload event for that spreadsheet can include that label's ID. The event is described as carrying the label's ID, and Anthropic's wording is "can include." The label comes from the uploaded file itself, and the beta covers Word, Excel, PowerPoint, and PDF files.